Running on your own machine and connecting to a web address are each handled by a separate part of the Pmitz plugin in the Claude Marketplace. If the connection goes to pmitz-mcp.web.app, the component involved is Pmitz Sandbox. For the component that runs on your computer, the name to look for is Pmitz Local.